**Splitting a rule that serves two Okta apps**

An audit turns up a single configuration that lets both an ingestion service and a reporting service, each its own Okta service app, federate to the Claude API. The recommended layout for Workload Identity Federation with Okta is different: no sharing across apps. Each service gets its own set of conditions, written in a `match` block and kept as narrow as that service's use case allows. Here that means replacing the shared resource with two, one Anthropic federation rule per app.